**`structuredContent` in a custom tool result**

`structuredContent` is an optional field on the object that a custom tool's handler returns in the Claude Agent SDK. It holds the result as a machine-readable JSON object. The field is returned alongside `content`, the array of result blocks, which stays required.

```typescript
import { tool } from "@anthropic-ai/claude-agent-sdk";
import { z } from "zod";

const add = tool(
  "add",
  "Add two numbers",
  { a: z.number(), b: z.number() },
  async (args) => ({
    content: [{ type: "text", text: `Sum: ${args.a + args.b}` }],
    structuredContent: { sum: args.a + args.b }
  })
);
```